**Lesson format in AI Fluency for Scientists (beta)**

AI Fluency for Scientists (beta) on Claude Academy is made of short lessons. Each one takes 2 to 7 minutes. Most are hands-on exercises carried out in Claude, so learners spend much of the course trying things themselves. Lesson 19, for example, runs 5 minutes and has the learner ask Claude to model a real decision from their work.